**Q: I assumed a message thread locks in all my settings once it's created. Do I really have to start over just to raise `max_tokens` for one long answer?**

You don't. In a message thread (beta on the Claude Messages API, where the server briefly keeps the conversation and you send only new messages), `max_tokens` may differ on every turn. The same freedom applies to `stop_sequences`, `stream`, `metadata` and `service_tier`, so you can stream one turn and not the next.

Only two groups are restricted. `system` and `tools` go on the create request alone, and fixed fields such as `model`, `thinking` and `tool_choice` must keep one value throughout. Fields outside those groups can generally change per turn, with `fallbacks` as a special case that follows its own rules.